**`getShareAudioStatus`, `muteShareAudio` and `unmuteShareAudio`**

These three methods belong to the media stream of the Zoom Video SDK for Web, the `stream` object obtained from `client.getMediaStream()`. `getShareAudioStatus()` returns the status of the audio that accompanies a screen share. `muteShareAudio()` mutes that shared audio and `unmuteShareAudio()` unmutes it; both are awaited. The screen-share guide of the partner-built Zoom plugin in anthropics/knowledge-work-plugins shows them together:

```javascript
const audioStatus = stream.getShareAudioStatus();
console.log('Share audio:', audioStatus);

await stream.muteShareAudio();   // Mute
await stream.unmuteShareAudio(); // Unmute
```